**Q: Which Coinversa Pulse tools are for builder analytics, and is there anything for looking up assets?**

The Coinversa Pulse plugin for Claude lists ten tools that share the `builder_` prefix: `builder_cohorts`, `builder_fills`, `builder_journey`, `builder_leaderboard`, `builder_lifecycle`, `builder_orders`, `builder_overlap`, `builder_profile`, `builder_retention` and `builder_traders`. For assets it lists two tools, `list_asset` and `list_assets`, whose names differ only by the final letter. These twelve are part of a larger set: the plugin's marketplace listing says it has over 100 tools in total, all of them read-only, drawing on Hyperliquid data.